**Can I keep my in-progress sessions and still enforce the new approval rule on them?**

Updating the agent won't do that. With Claude Managed Agents on Amazon Bedrock (beta), an agent update doesn't reach sessions that already exist, so setting `{"type": "always_ask"}` (the policy that makes each tool call wait for a person) leaves them unaffected.

To enforce approval, archive each existing session of the agent and start a new one in its place. The same applies to sessions of any coordinator that lists the agent. Before starting replacements, update that coordinator to name the agent's new version, and confirm that your session-creation code neither names an older version nor overrides the tools without its own `always_ask`.